**Claude Tag: memory and channel instructions**

Claude Tag keeps the feedback people give it in a channel in one of two places: memory or channel instructions. Memory is a set of notes that Claude writes itself, either unprompted or when someone asks, and it is advisory. Channel instructions are rules that a person writes deliberately for the channel. Claude reads them in every new thread, and they outrank memory. Most of the time, giving Claude Tag feedback is as simple as telling Claude in the channel.